While building an internal admin panel, a frontend-turned-backend developer named Leila adds a button that removes a trace feed from her organization's Claude account. Her small HTTP wrapper marks each header as required or optional, and she needs to know how to classify the one that names the API version.

On the Claude API's Delete a Telemetry Destination endpoint, which deletes a place the API sends spans to, the `anthropic-version` header is an optional string. Leila can mark it optional in her wrapper. When she does send it, the value used in the endpoint's example requests is `2026-10-21`:

```bash
curl https://api.anthropic.com/v1/organizations/telemetry_destinations/$DESTINATION_ID \
    -X DELETE \
    -H 'anthropic-version: 2026-10-21' \
    -H "Authorization: Bearer $ANTHROPIC_API_KEY"
```

The examples for Claude Platform on AWS and for Google Cloud (Anthropic managed) send the same header value.